**Besides one-off queries, the Sigma connector for Claude can also call a Sigma agent, correct?**

Correct. Calling a Sigma agent is how the Sigma connector for Claude lets you kick off agentic workflows, and its tool list includes one named `call_agent`. The Claude marketplace listing names that capability alongside two others. You can search across your organization for relevant data, and you can iterate on complex questions, working on them over several rounds instead of stopping at a single query. So there are three options to pick from: an organization-wide search for data, iteration on a complex question, or an agentic workflow started by a call to a Sigma agent.